Hana administers a Claude Console organization with eight workspaces, and her company was just approved for special access from Anthropic. She started a spreadsheet to track which workspaces she would need to switch on by hand.

She may not need the spreadsheet, because it depends on the kind of program. In the Claude Console, a program is what Anthropic issues to an organization after approving its application, and it applies to workspaces in one of two ways. Some programs, such as the Cyber Verification Program, apply automatically to every workspace that meets their requirements. Other programs need workspaces assigned to them. As an organization Admin, Hana can open Organization settings > Programs and read the program card, which states which way hers works. If it is automatic, her job is to make each workspace meet the requirements.